`subagentPromptCacheTtl` is the Claude Code setting for how long the prompt cache holds requests made outside the main conversation. That group includes subagents, workflows, and Claude Code's own background and helper requests, such as compaction and session titles. It takes the string `"5m"` for five minutes or `"1h"` for an hour, is valid in any settings file (User, Project, Local, or Managed), and requires Claude Code v2.1.242 or later.

```json
{
  "subagentPromptCacheTtl": "1h"
}
```